# Design note: one spend dashboard for Claude Managed Agents on several platforms

**Goal.** Our business units run Claude Managed Agents in different places, and we want a single dashboard of agent spend.

**Data model.** Claude Managed Agents is billed on two dimensions, so each session record has two main cost fields. The first is tokens, charged at the model's rates. The second is session runtime, listed at $0.08 USD per session-hour and accrued only while the session's status is `running`. A third, smaller field holds web search fees. A search triggered inside a session incurs the standard $10 USD per 1,000 searches, the same fee as web search on the Claude API, where it is charged in addition to token costs.

**Platform field.** The dashboard cannot apply one formula to every record, so each record also names its platform:

| Platform | Dashboard treatment |
| --- | --- |
| Claude Platform on AWS | Token and runtime charges for sessions convert to Claude Consumption Units at the standard rate, so the record is shown in those units. |
| Claude Models on Google Cloud (Anthropic managed) | Usage is billed in Claude Consumption Units here too. |
| Amazon Bedrock | AWS bills Managed Agents usage, and Anthropic's listed Managed Agents rates do not apply, so we take amounts from AWS billing. |
| Self-hosted Claude Managed Agents | Pricing comes from our Anthropic account team and is entered once we have it. |

**Rejected option.** An early draft had a single platform value called "AWS". We dropped it because Claude Platform on AWS and Amazon Bedrock handle these charges differently. Merging them would have applied Anthropic's session rates to Bedrock usage, where they do not hold.